A product manager at a coaching business, Lucía, wants a live dashboard showing when each Zoom session begins, when it finishes and when someone arrives. Her developer asks which notifications to subscribe to.

The `setup-zoom-webhooks` skill in the partner-built Zoom plugin for Claude, found in Anthropic's anthropics/knowledge-work-plugins repository, lists three common meeting events among Zoom's webhooks, the event messages that Zoom sends to an HTTPS endpoint. `meeting.started` means that a meeting has started. `meeting.ended` means that a meeting has ended. `meeting.participant_joined` means that a participant joined a meeting. These map directly onto Lucía's three dashboard signals. In the skill's Express.js example, the event name is read from the `event` field of the JSON body. For event types beyond the common ones, the skill points to `references/events.md`, its complete event types reference.